**Seeing what low, default and max effort do on your own machine**

A developer who wants direct evidence of how much work Claude Code does at different effort settings needs runs that differ only in that setting. Effort signals how hard the model should work, not how much it knows. The setup is to begin from an empty folder outside any repository, create a separate empty folder per run, and start a new session in each, pasting an identical prompt every time. One session runs at low, one at default and one at max, which together make up the effort comparison exercise.